The issue-triage timing test measured when cache-invalidating changes cost least, on an earlier Claude model that does not run the prefix check. Sessions began at low effort, then moved to default effort and added one tool. Cost per session was $0.95 USD with the changes made mid-session, $0.92 USD on the request that triggered compaction, and $0.75 USD on the first request after it. Accuracy stayed within run-to-run noise. Unchanged sessions cost $0.81 USD, but they are not a like-for-like baseline: they ran at default effort throughout, and two compacted a second time.